Enterprise Frontier Safeguards isn't unlocked by accepting its terms alone. For this beta feature on Claude Models on Google Cloud (Anthropic managed), Anthropic must also have a record that your organization doesn't process protected health information (PHI). Access arrives only when both are in place. The record has a consequence to weigh first: it rules out HIPAA readiness for that organization.